**Long saved rules crowd out the rest**

When a team saves rules for Claude in a Slack channel, a lengthy entry comes at a cost, since it crowds out everything else. That is why "remember for this channel" messages to Claude Tag should stay brief when they add to channel memory. One sentence can carry several marketing rules, for example that "sign up" is the verb, "signup" is the noun, and the product is never called a platform.